**I use a third-party wrapper library around the Claude API. My own code never edits history, so does the wrapper matter for thinking blocks?**

It can. On models with preserved thinking, such as Claude Sonnet 5.6, a prefix check fails when `system`, `tools` or an earlier message changed after Claude produced a thinking block.

Append-only code returns assistant turns untouched, reuses one copy of `system` and `tools`, and adds updates only as new messages at the end. Such code needs no change only if nothing rewrites its requests on the way. A library, proxy, or gateway sits in a position to do that rewriting, so compare what the wrapper actually sends with what your code handed to it.